**`Aspect` and zone outline fallbacks**

`Aspect` in a claude-for-manufacturing floor layout is the drawing's width divided by its height, and `Zones` lists the floor's areas, each with a box and optional outline points for an irregular shape:

```
Name (x,y,w,h)
Name (x,y,w,h) [x1,y1 x2,y2 ...]
```

The floor layout contract gives `daily-production-report` a fallback for each. If `Aspect` is missing, the skill uses the bounding box of all zones. If a zone has no outline points, as in the first form above, the skill draws that zone's box.